The fast mode requirements gate two operations after self-hosted Claude Managed Agents is upgraded from 0.16.0 or earlier. They concern agents that use fast mode with Claude Opus 4.8, or with any model on Amazon Bedrock, Microsoft Foundry, or a `bedrock-invoke` model gateway. Until such an agent is updated to meet the requirements, you can't save it, and you can't override a session's model with fast mode. Existing agents in that state run at standard speed with no error.